Tomás maintains a status bot for a shipping company, and it has just posted the wrong departure time to Zoom Team Chat. He asks how to look at that one post, correct it, or take it down altogether.

The Zoom Team Chat API addresses a single message at `/chat/users/{userId}/messages/{messageId}`, and three methods act on that path:

```
GET    /chat/users/{userId}/messages/{messageId}   getChatMessage
PUT    /chat/users/{userId}/messages/{messageId}   editMessage
DELETE /chat/users/{userId}/messages/{messageId}   deleteChatMessage
```

GET retrieves the message, PUT updates it, and DELETE removes it. The update uses PUT, although several other Team Chat updates, such as updating a channel, use PATCH. Tomás prefixes each path with the base URL `https://api.zoom.us/v2`. These entries come from `team-chat.md` in the Zoom plugin for Claude, which notes that scopes are set per operation and should be confirmed on Zoom's API Hub.